**I figured an empty session costs nothing until I send it a message. So why would tool calls stall on my self-hosted Claude Managed Agents Compose stack after a script created a dozen sessions?**

Creation is the moment a session takes a free worker, message or no message. The Compose stack starts 10 workers, and a worker runs only one session's sandbox container at a time. A session that never receives a message hangs on to its worker for up to an hour.

A dozen new sessions can therefore occupy all 10. Once that happens, tool calls from any other session wait for a worker, which looks like a call that never finishes. Archiving sessions you don't use is the remedy.